**Linking Claude Code cost to MCP tool results**

Requests in Claude Code that consume the result of an MCP (Model Context Protocol) tool are labeled on the OpenTelemetry cost counter, `claude_code.cost.usage`; requests that consume none go unlabeled. Servers that are built in, proxied by claude.ai, or listed in the official registry show their actual names. A server the user configured may show `"custom"` unless `OTEL_LOG_TOOL_DETAILS=1` is set. The server is reported in `mcp_server.name` and the tool in `mcp_tool.name`.